Connecting to veriacta.ai and answering questions about the law of European countries and of the EU are handled by two separate items in one Claude plugin. The connection comes from a connector called Veriacta, while the question answering belongs to a component called veriacta, a name that differs only in its lowercase first letter. Both appear under "What's included" on the Claude marketplace listing for the plugin that bundles them, VeriActa.